Asked for a sum or a simple fact, the executor just answers. Asked to weigh a design, an architecture, or a risk, with only analysis or a recommendation to return and no other tool calls, it consults the advisor model first. About to make its first state-changing move on a task, it must already have consulted, under what Anthropic calls the Hard rule. Those instructions make up the Opus checkpoint block, a non-default system prompt addition for Opus executors seen under-calling the Claude API's advisor tool (beta).